**`client.beta.memory_stores.memory_versions`: retrieve and list**

`client.beta.memory_stores.memory_versions` reads beta memory versions in the Anthropic Python SDK. `retrieve(memory_version_id, *, memory_store_id, **params)` calls GET /v1/memory_stores/{memory_store_id}/memory_versions/{memory_version_id} and returns a `BetaManagedAgentsMemoryVersion`. `list(memory_store_id, **params)` calls GET /v1/memory_stores/{memory_store_id}/memory_versions and returns `SyncPageCursor[BetaManagedAgentsMemoryVersion]`. The store ID is keyword-only in `retrieve` and is the first argument in `list`. Below, `client` is an SDK client and `params` holds keyword arguments.

```python
version = client.beta.memory_stores.memory_versions.retrieve(
    memory_version_id, memory_store_id=memory_store_id, **params
)
versions = client.beta.memory_stores.memory_versions.list(memory_store_id, **params)
```